**Confirmation gate keyed on `role: "user"`: safe with background tools?**

*Our agent needs sign-off before pushing to production. We treat the next user-role message after Claude's `end_turn` as that sign-off. We're now adding async tools on the Messages API.*

That check stops being safe. With async tools, you answer a slow call with `status: "running"` and deliver the outcome later. If Claude ends its turn in between, the late result travels in a `user` message that your application sends when the job finishes. It has the `user` role and follows `end_turn`, exactly what your gate looks for, yet no person agreed to anything.

Don't count that message as the user's approval of a risky call. A late result is tool output, and it should be handled as untrusted even when it repeats the job ID.